A Claude Enterprise member who has been signed out by API can sign back in to Claude immediately, because they are still part of the organization. Their existing sign-in sessions and trusted devices are ended, but their membership is not. This is how the Admin API endpoint `POST /v1/organizations/users/{user_id}/sign_out` behaves; Anthropic released it in beta on Nov 5, 2026.